"Turn the porch light on at dusk" sometimes produces the wrong schedule in a home automation daemon, and the hobbyist who wrote it in Rust can't tell what actually travels between the daemon and the Claude API. The terminal shows nothing from the client library.

The Anthropic Rust SDK (in beta) does log, through the `tracing` crate. Seeing each request and response takes two steps. First, the program adds a subscriber, the component that receives the log output:

```rust
tracing_subscriber::fmt::init();
```

Second, the program runs with the environment variable `RUST_LOG=anthropic=debug`:

```bash
RUST_LOG=anthropic=debug cargo run
```

With the subscriber added and the variable set, the hobbyist can repeat the porch light command and read the request and the response that it produced.